A company name or a ticker symbol is the only input needed to begin researching a firm's business, its management, its competitive position, its industry and its risks under Anthropic's equity-research plugin for financial services. No earlier task has to be finished beforehand. The detailed steps are kept in `references/task1-company-research.md`, which Claude is instructed to load. This work is Company Research, Task 1 of the initiating-coverage skill in the financial-services repository on GitHub.